Last week, an amateur football league's scheduling agent lost access to a connected tool, and the developer heard about it from a coach. Today she adds an alert for that kind of failure and waits for last week's incident to show up. Nothing arrives.

Claude Managed Agents webhooks (beta) never backfill. An event goes only to the endpoints that are subscribed to its type at the moment it is emitted. Her new subscription to `vault_credential.refresh_failed`, which fires when an `mcp_oauth` credential cannot be refreshed, covers future failures only.

The same rule applies to a disabled endpoint: whatever was emitted while it was disabled is not replayed after it is re-enabled. She should subscribe to every event type the league's app may depend on before it is needed, and fetch resources through the API to learn about anything earlier.